**Quick one: in a customer-held EFS bucket, do `slab/` and `media/` follow the same rules for permanent deletion?**

They follow different rules. In an Amazon S3 bucket set up for Enterprise Frontier Safeguards (EFS), object versions under `media/` and `safeguards-data/media/` can be permanently deleted by the role `anthropic-efs-${RoleDigest}-media-erasure`, where RoleDigest is the 20-character value that makes the stack's role names its own.

Under `slab/` and `safeguards-data/slab/`, no request can do that, because the bucket policy denies it to every principal:

```yaml
- Sid: NobodyHardDeletesSlabVersions
  Effect: Deny
  Principal: "*"
  Action: s3:DeleteObjectVersion
  Resource:
    - Fn::Sub: "${RetentionBucket.Arn}/slab/*"
    - Fn::Sub: "${RetentionBucket.Arn}/safeguards-data/slab/*"
```

Slab versions still go away, since the bucket's lifecycle rules continue to remove them while this statement stands.